**Am I right that with Wealth.com connected, Claude can write something I could actually take into a client meeting?**

Yes. Drafting an executive summary that a financial advisor can bring straight into a client meeting is one of the requests that the Wealth.com listing in the Claude marketplace describes. The listing names two other requests alongside it. An advisor can ask Claude to walk through a client's estate snapshot, or to flag planning risks and gaps for that client. To prepare for a meeting, for example, an advisor could ask for the snapshot walkthrough first, follow with a question about risks and gaps, and finish by requesting the summary.